Step one of the tracked changes workflow in the docx skill (part of the resume-generator demo in anthropics/claude-agent-sdk-demos) is titled "Get markdown representation." Claude converts the Word document to markdown with pandoc and keeps any tracked changes that the document already contains:

```bash
pandoc --track-changes=all path-to-file.docx -o current.md
```

The output file is `current.md`. The `--track-changes` option accepts `accept`, `reject` or `all`, and this step uses `all` so that tracked changes are preserved in the markdown.